**`BetaEnvironment` as the return type of Archive Environment (Claude API, beta)**

`BetaEnvironment` is the object that the Claude API returns from its beta Archive Environment endpoint, `POST /v1/environments/{environment_id}/archive`. It is the unified Environment resource, meaning that one object type represents both cloud environments and self-hosted environments. A client that archives an environment therefore receives a `BetaEnvironment` in the response whichever of the two kinds the archived environment is.